**Q: We send a lot of parts out for finishing. Does the Claude for Manufacturing date check account for that, or only in-house time?**

It accounts for it as a step of its own. Outside processing lead time, the wait while parts are away for work done outside the plant, is the fourth item in the quote-build skill's delivery-date check, following the job's work content, the existing load and material lead time. The skill describes this lead time as easy to forget and often the real constraint on a date. It illustrates the point with black oxide: at five working days a lot, that is "a week the machines cannot recover." Spare capacity on the shop's own work centres does nothing to win that week back.